After regenerating types from the newest Model Context Protocol (MCP) draft schema, a developer at a design-tool startup finds that a definition his client used is gone. He begins searching commit history by hand to learn why and where it last existed.

SEP-2596, MCP's feature lifecycle policy (created 2026-04-17), leaves a shorter trail. When a removal decision is taken, the feature is deleted from `schema/draft/schema.ts` (where it was present) and from the draft specification prose. That revision's changelog gains an entry under the "Removed" heading, which links to the deprecation SEP (the proposal that retired the feature) and to the last Final revision containing it.

He can also start from the deprecated registry, the single page listing outgoing features. A removed feature's row moves to the registry's Removed section, with a link to that changelog entry.